**The `canceling` state (Claude API Message Batches)**

`canceling` is the state that a Message Batch in the Claude API enters once cancellation is initiated. A Message Batch is a batch of Message creation requests, and cancellation is started through the endpoint below. While the batch is in `canceling`, the system may complete any in-progress, non-interruptible requests before it finalizes the cancellation.

```
POST /v1/messages/batches/{message_batch_id}/cancel
```